The backend team at a logistics firm is arguing over a new shipment-questions chat feature. One engineer assumes that reaching Claude on Google Cloud's Vertex AI forces them onto a single library, and another would rather add no library at all. They have three routes from their server to Vertex. The server can use one of Anthropic's SDKs (software development kits), which are officially provided for Python, TypeScript, Go, and Ruby. It can use Google's official Vertex SDKs instead. It can also send a plain HTTP request. Whichever route they choose, the call comes from their own server and never from client-side code, and every request includes Google Cloud credentials, the model name, the messages list, and max tokens.